**`data-ref` and `doc-pin` in an html-plan mockup**

In an html-plan `doc-mock`, `data-ref="name"` makes an element a comment target, and `<doc-pin ref="name" title="…">` puts a numbered pin on its corner. Placement is adjusted with `anchor="tr|tl|br|bl|r|l|c"` and `offset="dx,dy"`, while `at="x%,y%"` places a pin with no element. A pin is a description only: a title of a few words and an optional one-sentence body. Readers comment on the mockup, not on a pin. Pins on neighbouring elements should get different anchors.

```html
<doc-mock frame="none" w="440"><template>
<span class="btn" data-ref="later">Send later ▾</span></template>
  <doc-pin ref="later" title="New button">Send is unchanged.</doc-pin>
</doc-mock>
```